A forgotten export in a shell profile, an old CI secret, or a stale entry in a container's environment is enough to keep federation from taking effect. If any of them still supplies a static key, the Anthropic SDK picks it up ahead of Workload Identity Federation, the Claude API feature that authenticates workloads with short-lived tokens, and does so silently. The variable to look for is `ANTHROPIC_API_KEY`, which outranks the federation tiers in credential precedence. Check all three locations and make sure it is unset wherever the migrated workload runs.